A browser-testing agent fills its context window with page snapshots, so its developer had the Claude API clear old tool results automatically. The window problem went away, but small clears now happen nearly every turn and the agent keeps paying to write its cache again.

The feature in use is context editing, the server-side clearing of old tool uses or thinking. Every clearing pass rewrites the cached conversation, so frequent clears are the expensive pattern.

Two settings address it. First, raise the trigger so that clears stay infrequent and happen in a few large batches. Second, set `clear_at_least`, which defines the minimum amount a clear must remove. A clear that would remove less is skipped, so the agent pays for a cache write only when enough space is freed to justify it.